**Q: I heard Opus 4.6 in fast mode got the whole 1M context window in Claude Code 2.1.50. True? And can I turn 1M context off, or list the agents I've configured?**

True: in Claude Code 2.1.50, Opus 4.6 (fast mode) gained the full 1M context window. The same release added the `CLAUDE_CODE_DISABLE_1M_CONTEXT` environment variable, which disables 1M context window support.

To see your agents, use the CLI command that 2.1.50 added to list all configured agents:

```bash
claude agents
```

Version 2.1.50 also added support for a `startupTimeout` configuration for LSP (Language Server Protocol) servers.